Dana sells managed IT services and records her discovery calls on video. She would like last quarter's conversations to appear in her sales records without typing them up.

In the grow-pipeline skill of Anthropic's Small Business plugin, the Zoom connector adds recorded discovery and sales calls to Step 4, the step that logs activity through `crm-autopilot`. Two limits apply. The connector is read-only, and it covers only meetings that the owner hosted or attended, so a call Dana's colleague took without her is out of reach.

Zoom's recordings list covers a one-month window per call to the connector. For that reason the skill has a sweep ask month by month rather than request a longer range that Zoom cannot return. Covering Dana's quarter means asking for each month in turn.